Dust, a platform for building and running enterprise AI agents, recorded an increase in autonomous tool-calling depth with Claude. Depth here means the number of tool-calling steps an agent takes in one run, and it rose from 4–5 to 8+. No engineering changes were needed for the gain, according to Anthropic's case study of Dust, which does not state which Claude versions were used.